Customer-managed encryption keys cover part of the data for Claude Enterprise MCP tunnels. The organization's key encrypts the tunnel names and certificate authority (CA) certificates that the organization adds while the key is active. Anthropic's key encrypts three other kinds of data: the names of tokens, certificate fingerprints, and connector URLs.